**Reading every page of an organization's service accounts**

Collecting all service accounts from the Claude API can take several requests. After each response, check whether a cursor for a further page came back. If it is null, the listing is complete. If it is a string, send that opaque value in the next request. In the beta List Service Accounts endpoint, `GET /v1/organizations/service_accounts`, the response field holding the cursor is `next_page`, and the query parameter that receives it is `page`.